A registry value that comes back after deletion at the next start of Claude Desktop on third-party (3P) or its Windows service, and that remains after the app is uninstalled, is expected behavior for the `claude.exe` exclusion from Windows Error Reporting. Claude Desktop can write that value under `HKCU`, and installs that use the `.msix` package can also get it under `HKLM`. An administrator who needs certainty that a device has the exclusion should set the value directly instead of relying on the app to write it.